An automation engineer, Rafael, wrote a script that reads the API key from a reference laptop's settings files and pushes it out to the rest of the fleet.

With Claude Desktop on third-party (3P), that reading step returns the wrong thing. A tool that reads a saved key from the `configLibrary/` files gets the encrypted value, which only the secure storage of the OS user account that saved it can decrypt. Rafael must not write that value into another device's files, a managed profile, or a bootstrap response.

Writing is a different matter. A tool that writes an unencrypted key into the `configLibrary/` files still works, and the app encrypts that key at the next launch where secure storage is available. Rafael's script should start from the original key and never from the value stored on the reference laptop.